**Q: We moved from Claude Opus 5 to Claude Opus 5.5 and left effort unset in both. Same setting, right?**

No. On the Messages API the default effort, which governs how much the model thinks, calls tools, and self-verifies, differs by model:

| Model | Default effort |
| --- | --- |
| Claude Opus 5 | `high` |
| Claude Opus 5.5 | `medium` |
| Claude Sonnet 5.5 | `high` |
| Claude Fable 5.2 | `high` |

Your upgrade took you from `high` to `medium`. Setting the old level explicitly doesn't guarantee identical behavior either, because the amount of thinking at a given level can differ from one model to the next. Whenever you upgrade to a newer Claude model, sweep effort again on your own tasks.